The header `anthropic-ratelimit-requests-remaining` is one of the Claude API's rate limit response headers, all of which follow the pattern `anthropic-ratelimit-*`. Anthropic's C# SDK exposes it on the raw HTTP response obtained through `WithRawResponse`. `TryGetHeaderValues` takes the header name and returns the values through an `out` variable.

```csharp
AnthropicClient client = new();

using var response = await client.WithRawResponse.Messages.Create(new MessageCreateParams
{
    Model = "claude-opus-5-6",
    MaxTokens = 1024,
    Messages = [new UserMessageParam { Content = "Hello" }],
});

if (response.TryGetHeaderValues("anthropic-ratelimit-requests-remaining", out var values))
{
    Console.WriteLine(string.Join(", ", values));
}
```